**Q: I have admin rights and the customer's details, so this looks self-serve. Any reason to contact Anthropic before attaching their EFS bucket?**

Yes, while Enterprise Frontier Safeguards (EFS) is in beta. Speak with your Anthropic account team before you attach a customer's bucket, and likewise before you register a customer's key. The attach isn't confined to that one customer: it can affect whether Transcripts and Safety Cases arrive in your organization's buckets, and your own bucket is one of those. This holds on Claude Platform whether you connect the bucket in the Claude Console or through the Admin API.